# Timeline: one memory file between two syncs

Follow a single file, `tone.md`, through a Claude Managed Agents (beta) session in a self-hosted sandbox. The memory store "User Preferences" is attached with `access: "read_write"`. The worker, which is the process on your host that downloads stores and syncs them, has placed it at `/mnt/memory/user-preferences/`.

1. **First sync.** The file on disk matches the memory in the store. Later changes are measured from this point.
2. **Someone edits the memory in the Claude Console.** Only the store has changed, so no conflict exists yet.
3. **The agent calls `edit` on `tone.md`.** The call succeeds, but it changes only the local copy. The memory has now changed on both sides since the previous sync, which is the definition of a conflict. Had the agent deleted the file, the conflict would still exist, because a deletion counts as a change.
4. **Second sync.** The worker resolves the conflict. The store holds a changed version, so that version overwrites the file and the agent's edit is lost.
5. **Afterward.** The agent is told nothing. One warning in the worker's log is the only sign of the loss.

Two variations show the rest of the rule. If the agent had deleted the file in step 3, the worker would write the store's version back to the sandbox, again discarding the agent's action silently. If step 2 had been a deletion in the store, the edited file would win and the worker would create the memory again from it.

Step 3 carries the practical warning: a successful tool result confirms the local change, not its arrival in the store.